**Disk space for the offline Linux package of Claude Desktop on 3P**

The offline Linux package of Claude Desktop on third-party (3P) takes about 3 GB of disk space on a device. That figure covers the package alone. Each user who runs tasks also needs free space in their home folder, in the amount that the app's system requirements list. Check the storage of every device before you install the `.deb`.